**Q: Before I try the B12 Website Generator extension in Claude, I'm assuming a business name alone is enough to get a site. Is that right?**

No, a name alone is not enough. The B12 Website Generator extension for Claude needs two things from you to create a website. The first is a name for the project or business. The second is a description of that project or business, and B12's listing gives goals and structure as examples of what the description can cover. The extension, which is powered by B12, uses AI to create the site, including its design, code and copy.